A platform engineer at a publishing house, Tomás, names a cloud storage bucket in a request to the Claude API and gets a conflict response. He thought the bucket was free and wants to know what to change.

The response has HTTP status 409 and the error code `storage_in_use`. The Claude API beta reference explains this code as covering two cases: the bucket is already in use, or it was in use recently. Because recent use also counts, a bucket that is no longer in use today can still trigger the error. The documented fix is to name a different bucket, so Tomás picks another one and sends the request again.

His error handler can match on the details object, `BetaStorageInUseErrorDetails`, whose only field repeats the code:

```
error_code: "storage_in_use"
```